A script that manages allowed and blocked hosts through the beta Claude Tag API, which only Claude Enterprise organizations can use, may not be able to modify every Bundle. If the organization has an on-call setup, for example, the Bundle attached by that setup has to be changed in claude.ai. It belongs to the set of Bundles that the API can't change.